A database administrator is about to let an AI agent move data to a new system. What worries her is a job that looks finished but leaves small errors behind.

Cognition, maker of the AI software engineer Devin, saw exactly that. On one database migration, a prior Opus model technically finished the job but introduced a series of subtle bugs along the way.

Claude Fable 5 behaved differently in Cognition's account, published in a claude.com article on July 10, 2026. On a migration that had tripped up earlier models, it first stated the invariants it would hold itself to, meaning the conditions that had to stay true throughout the work. It then executed against them. The article presents this as one example of Claude Fable 5 staying clear-headed in messy context.